`/code-review ultra --fix` combines two steps in Claude Code. First it runs ultrareview, the deeper code review that takes place in the cloud. Then, when the findings arrive back in your session, it asks Claude to apply them to your working tree.

```text
/code-review ultra --fix
```

The cloud step needs authentication with a claude.ai account, among other requirements. On Amazon Bedrock, Google Cloud's Agent Platform, or Microsoft Foundry, ultrareview isn't available, and Claude Code reviews locally in your session instead.